A restaurant group's area manager is about to ask Claude how sales are doing. He knows that the figures sit in a particular table and that he cares about lunch service over the last two months, yet his draft question mentions neither.

The tips in the `/analyze` skill of Anthropic's Data Analyst plugin suggest adding both. Users are advised to be specific about time ranges, segments or metrics when possible, and to mention table names if they know them, which speeds up the process. He rewrites his question to name the two-month period, the lunch segment, the sales metric and the table, and types it in the form `/analyze <natural language question>`.

If he goes on to ask something broader, such as why lunch sales differ by location and month, the skill notes that Claude may break complex questions into multiple queries.